An elevator-maintenance firm wants the Claude usage of a parts-catalog normalizer charged to its own Claude organization. The tool's developer opens a blank task list and needs the steps in sequence.

Linked billing, a beta feature of Claude Platform OAuth, goes in this order:

1. The developer creates a user profile, a record in the developer's organization that stands for the firm.
2. Someone at the firm clicks the "Link your Claude organization" button in the product and approves the developer's OAuth app on Claude's approval page. That person needs the Admin or Billing role in the firm's Claude organization.
3. The back end sends the firm's Claude API requests as the app's operator service account, a non-human account in the developer's organization.

Steps 1 and 2 are setup, and the firm links once. The payer, developer or firm, is chosen afresh on each request in step 3.